**How thick a host-styled border is in a Claude MCP App**

Half a pixel, written `0.5px`, is the border thickness that Claude's host client offers to MCP Apps, the interactive interfaces embedded in a conversation. Radius and shadow each come in several sizes, but border width has a single choice among the style variables. A developer who wants outlines that match Claude references that one CSS custom property, which is named `border-width-regular`.